Priya maintains build runners for a logistics company. One session lists two repositories, `acme/api` and `Acme/API`, and she worries that her custom clone script will drop both into the same directory and overwrite one with the other.

She runs a Claude Code self-hosted environment (public beta on Team and Enterprise plans), where her own runner process executes cloud sessions. Her script is the `checkout` lifecycle hook, which replaces the runner's built-in clone and fetch for each repository. The runner tells it where to leave the working tree through `CLAUDE_RUNNER_CHECKOUT_PATH`, which ends in a folder named `<repo-owner>-<repo>`, such as `acme-api`.

Two repositories in one session never share a folder, even when their names differ only in case. With `acme/api` listed first and `Acme/API` second, the first gets `acme-api` and the second gets `Acme-API-2`. Priya should clone into the path she is given instead of computing the folder name herself.